**A served-version change that may have no update record**

A history of which version a Claude plugin served can have gaps if it is built only from `claude_plugin_served_version_updated` activities in the Compliance API feed. A version that starts being served the moment it is created may leave no activity of that type. The creation record, `claude_plugin_version_created`, covers this case with a flag named `became_served_version`. True marks an immediate takeover. False means creation left the served version alone, and promoting the new version afterward does produce a `claude_plugin_served_version_updated` activity. Both types are returned by `GET /v1/compliance/activities`.